**Can I copy a custom connector's full MCP endpoint address out of the List Connectors response?**

Not the full address. In the Claude Connectors API (beta, Claude Enterprise only), the `url` field that `GET /v1/organizations/connectors` returns holds just the origin, in the form scheme://host[:port]. The path and the query string are never included. A connector stored as `https://mcp.example.com/v1/tools?team=a` would be reported like this:

```json
"url": "https://mcp.example.com"
```

The field can also be null, which occurs when the stored URL has no publishable origin, so handle that case when you parse the results.